Three questions are put to a contributor whose cookbook proposal is declined in a sample reply from Anthropic's claude-cookbooks repository. The contributor is asked which specific Claude API features the proposal showcases, how it is differentiated from existing documentation, and whether users can run it self-contained without external dependencies. They appear as a bulleted list in the Proposal Decline Response, an example template in the `review-issue` command.